"Nothing got flagged, so I merged it," says Tobias, a junior developer on a payments dashboard team. He had left Claude Code running for an hour in auto mode and took the quiet run as a sign that the code was right. A wrong date calculation turned up two days later.

Tobias misread what auto mode does. In Claude Code's auto mode, a classifier reviews most actions for danger. It flags dangerous actions and never judges whether the code is actually correct, so a logic mistake is outside its job.

Using auto mode therefore leaves the verification bar exactly where it was. Tobias should set that bar by how unsupervised the run was. Since nobody watched this one, it needed a real check of the changes before merging.